A fitness studio owner refreshes her weekly class lineup by swapping old workout recordings for new ones, and her web contractor wants to do the swap automatically through Zoom. The job is to see which videos a playlist holds, add some and drop others. For Zoom Video Management, the granular OAuth scopes reference in the partner-built Zoom plugin's oauth skill (repository anthropics/knowledge-work-plugins) pairs those three endpoints with these scope strings:

```
List playlist videos     video_mgmt:read:list_playlist_videos
Add playlist videos      video_mgmt:write:playlist_videos
Delete playlist videos   video_mgmt:delete:playlist_videos
```

Each is also listed in an `:admin` form, for instance `video_mgmt:delete:playlist_videos:admin`. The reference files these endpoints under its Videos group rather than under Playlists, which is where the contractor had first looked. Adding videos uses the verb `write`.